**Q: Zoom Meeting SDK on the web: how do I turn on debug logs?**

Pass `debug: true` when you initialize the client. The testing guide in the Zoom plugin for Claude, part of Anthropic's knowledge-work-plugins repository, creates a client with `ZoomMtgEmbedded.createClient()` and then calls `client.init()` with an options object. The `debug` flag sits in that object next to other options, which in the example are `zoomAppRoot` and `language`:

```javascript
const client = ZoomMtgEmbedded.createClient();

client.init({
  debug: true,  // Enable debug logs
  zoomAppRoot: document.getElementById('meetingSDKElement'),
  language: 'en-US',
});
```

Here `zoomAppRoot` is set to the page element with the ID `meetingSDKElement`, and `language` is set to `'en-US'`.